"The sessions still say **Idle**, so did the stop even work?" A support lead at a language-exchange app sends that question with a screenshot after a developer halts the profile-matching agent.

The label doesn't signal a failure. The console on a self-hosted Claude Managed Agents server can keep showing an agent's sessions as **Idle** while the agent itself is marked **Pausing…** or **Paused**. Session labels there are not a reliable sign of a pause.

To confirm, the developer retrieves the agent with the Python SDK and reads its status until `status.type` is `paused`, usually within 30 seconds:

```python
client = Anthropic()

agent = client.beta.agents.retrieve("agent_local_011CYm1BLqPXpQRk5khsSXrs")
print(agent.to_dict().get("status"))
```

Even `paused` covers only what the server recorded, so she also checks which containers or pods still run.